**Q: When will the ip-legal plugin's infringement triage offer to write a cease-and-desist letter?**

Two conditions must both hold. The triage output has to point toward an assertion, and the enforcement posture in your practice profile (the configuration written by the plugin's cold-start interview) has to support it. Only then does the infringement-triage skill, part of Anthropic's claude-for-legal repository, tell Claude to offer a draft through `/ip-legal:cease-desist`.

The offer makes three points. The flag list from the triage will serve as the factual basis for the letter. The approval chain from the practice profile will be applied. And, in the skill's words, "the letter won't go anywhere without the approver signing off."